**Can I control what Claude Code keeps when it summarizes my conversation?**

*I'd like the summary to hold on to the parts I care about.*

Yes, in two ways. Compaction is the summarizing of conversation history, and you can steer it by adding instructions after the `/compact` command, which tell Claude what to preserve:

```text
/compact Focus on code samples and API usage
```

You can also customize compaction behavior in the CLAUDE.md file at the root of your project. Add a heading and your preference beneath it:

```markdown
# Compact instructions

When you are using compact, please focus on test output and code changes
```

The command carries instructions you type at that moment, while the CLAUDE.md version lives with the project and is loaded into context at session start.